**Authentication for List Work Items on the Claude API**

List Work Items (`GET /v1/environments/{environment_id}/work`, beta) accepts the environment key as a bearer token in the `Authorization: Bearer` header. It rejects a Claude API key. Anthropic's curl example for the endpoint can mislead here, because it writes the header this way:

```bash
-H "Authorization: Bearer $ANTHROPIC_API_KEY"
```

Despite that variable name, the value sent has to be the environment key. Claude Platform on AWS and Claude Models on Google Cloud (Anthropic managed) use their own platform credentials instead.